**Q: Since `sessionRetentionHold` is deprecated anyway, can I pull it from our Claude Desktop config today and sort out the retention numbers afterward?**

No, not if you want to keep the idle sessions it has been holding. For Claude Desktop on third-party clouds, Anthropic's changelog entry of November 3, 2026 gives a specific order for moving off Suspend session deletion (`sessionRetentionHold`). First, set `chatSessionRetentionDays`, `coworkSessionRetentionDays`, and `codeSessionRetentionDays` to 3,650 days, both in the configuration that sets them and in each per-group policy that sets any of them. Second, remove `sessionRetentionHold`, and do so only once devices have the new periods. The deadline for acting is 12 pm PT on December 17, 2026.